An owner who can see why an order was suggested tends to approve it in a minute, while one who cannot see the reasoning ends up rebuilding the whole list by hand. That is the argument Anthropic's inventory-planner skill, in the small-business plugin, gives for showing its work. Every entry on the buy list it produces displays five figures: the sales velocity in units per day, the days of cover, the lead time, the quantity to order and the cost.